The Claude Cookbook zoom tool notebook, which gives Claude a tool for magnifying image regions, is written in Python with the Anthropic SDK. Setup installs three packages, and the kernel may need a restart before the updated packages can be used:

```python
%pip install -q anthropic pillow matplotlib
```

The notebook then imports the SDK and Pillow's image class, creates a client and selects claude-fable-5 as the model:

```python
from anthropic import Anthropic
from PIL import Image as PILImage

client = Anthropic()
MODEL = "claude-fable-5"
```